**Q: I figured MCP would be left out of a Bedrock-focused course. Does "Claude with Amazon Bedrock" on Claude Academy skip it?**

It doesn't. The Claude Academy course "Claude with Amazon Bedrock" devotes a full module to the Model Context Protocol (MCP). Following an introduction to MCP, the lessons cover MCP clients, project setup, defining tools with MCP, the server inspector and implementing a client. Resources get two lessons, one on defining them and one on accessing them. Prompts also get two, on defining prompts and on using prompts in the client. An MCP review and a quiz on Model Context Protocol end the module, and the "Agents" module comes next.